The migration update from `coordinator` to `multiagent_20261001` in Claude Managed Agents (beta) is a full replacement of the `multiagent` block. Whatever it omits falls back to a default: `advisor` is disabled, and `subagents.predefined_agents` is empty. Resending both keeps the advisor model and the listed subagents:

```json
{
  "multiagent": {
    "type": "multiagent_20261001",
    "subagents": {
      "type": "enabled",
      "predefined_agents": [
        { "type": "agent", "id": "agent_01HqR2k7vXbZ9mNpL3wYcT" }
      ]
    },
    "advisor": { "type": "enabled", "model": "claude-opus-5-6" }
  }
}
```

Neither this type nor advisor models are available on Amazon Bedrock.